Hand-written glue between an MCP server and a Claude agent duplicates work that the SDK already does. A Go or PHP developer who wants Claude to call the server's tools inside an automated loop does not need to redefine each tool, and neither does someone working in Python, TypeScript, Java, Ruby or C#. All seven SDKs convert MCP tools into tools for the tool runner, their beta helper for the agentic loop, and that conversion is the one to rely on.